The bdct-tester agent is included in the Swagger Contract Testing plugin in the Claude marketplace. It is described as an agentic driver for Bi-Directional Contract Testing (BDCT). The agent is meant to be invoked when the user wants to implement a full BDCT flow end-to-end, and its work includes generating high-coverage consumer Pact tests.